**Grepped our repo and found `"type": "disabled"` under `thinking` in calls to several older models. Which of those survive a move to Claude Sonnet 5.6?**

None of them. Whether the code was written for Claude Sonnet 5, Sonnet 4.6, Sonnet 4.5, Sonnet 4, Haiku 5.5 or Haiku 4.5, sending `thinking={"type": "disabled"}` to `claude-sonnet-5-6` through the Messages API gets a 400 `invalid_request_error` with this text:

```text
"thinking.type.disabled" is not supported for this model. Use "thinking.type.adaptive" and to minimize thinking, set "output_config.effort" to "low".
```

Claude Sonnet 5.6 accepts only adaptive thinking, in which the model determines when and how much to think. At each call site, replace `"disabled"` with `"adaptive"` or delete the field, and set `output_config.effort` to `"low"` for the least thinking.